Audit log events for some Claude Enterprise organizations have to be read through the Compliance API, since the "Export logs" button doesn't work for them. The condition that triggers this is the use of customer-managed encryption keys on an Enterprise plan. An Owner who can't export with the button should check whether the organization has such keys in use and, if it does, retrieve the events from the Compliance API.